Three US states are singled out for auto-renewal rules that set specific consumer/B2B notice requirements: Illinois (815 ILCS 601), New York (GBL §527-a) and California. Rules in other states vary. This list, tagged `[jurisdiction — verify]`, comes from the jurisdiction delta check in saas-msa-review, the SaaS subscription agreement review skill in the commercial-legal plugin of Anthropic's claude-for-legal repository. The check has Claude look at the contract's governing law before accepting a playbook position at face value.